**Templates for the tasks a lead sends out in Claude Managed Agents**

Subagents in a Claude Managed Agents multiagent session (beta) see none of the lead's conversation. Each runs in its own thread, and what the threads have in common is the container's filesystem. A task message has to stand alone, and it has to give input and output paths, since one specialist's work reaches another through files. The templates below use placeholders for the lead to fill.

**For a concurrency reviewer**

```
Changed files: <paths>
Invariants that must hold: <list>
```

These two items are the reviewer's whole brief. The reply format can live in the reviewer's own `system` prompt, which confines it to the files it was pointed at and demands three parts per finding: file:line, the interleaving that triggers the bug, and a suggested fix. A reviewer that finds nothing is told to say so plainly.

**For a test writer**

```
Module: <path>
Behavior to pin down: <description>
Test command: <command>
```

The test writer's brief shares no fields with the reviewer's, even though both concern the same change.

**For a document extractor and its verifier**

```
Extractor  Read: <document path>   Write: <JSON path>
Verifier   Read: <JSON path> and <document path>
           Write: <corrections path>
```

This pair belongs to an extract-verify-finalize pipeline. A fast extractor, for example on Claude Haiku 5.5, writes one JSON file for each input document. The verifier compares each file with the document it came from. The lead then applies the corrections and saves the final table under `/mnt/session/outputs/`. The verifier cannot read the extractor's thread, so the JSON path in its task must be the one the extractor was told to write.